**Q: If I use the audit-support skill from Anthropic's finance plugin, its conclusions count as audit advice and I can skip a reviewer, right?**

No. The audit-support skill, part of the finance plugin in Anthropic's knowledge-work-plugins GitHub repository, states that it does not provide audit or legal advice, and that all testing workpapers and assessments should be reviewed by qualified financial professionals. Its job is to support SOX 404 compliance work, meaning management's assessment of internal controls over financial reporting. That support includes classifying control deficiencies, planning remediation and testing common control types. The skill also notes that "significance" and "materiality" are context-specific concepts that are ultimately assessed by auditors.